**No offsets for title bars or magnification**

An executor, the application code that performs Claude's browser actions, adds no offset for window borders and makes no adjustment for an earlier `zoom`. Every position in the browser use tool (`browser_toolset_20260801`), including a `zoom` `region` and clicks that follow a zoomed image, counts from the rendered page's top-left corner in the pixel space of a full `screenshot`. These units are viewport pixels. Keep screenshot dimensions constant, because `claude-sonnet-5-6` and the other supported models are given no display size by the toolset and work it out from those images.